`citations.enabled=true` is the per-document setting that turns on citations, the Claude API feature that returns passages supporting Claude's claims. It has to be set on each document in the request. Mixing is not allowed: one request cannot contain some documents with citations enabled and others without. In the Python SDK, every `document` block carries this entry:

```python
"citations": {"enabled": True}
```